The `session` skill of the law-student plugin in Anthropic's claude-for-legal repository checks for a study plan before it asks questions. If the following file exists, the skill loads it:

```
~/.claude/plugins/config/claude-for-legal/law-student/study-plan.yaml
```

It then reads the file's `session_history`, the record of earlier session results, for the subject being studied. That history is used to weight subtopics toward the areas where the student has been weak.